A front-end developer on a gym-membership platform needs an identifier for the product so that customers can approve it with their Claude accounts. She isn't sure where it comes from or who can get it.

She needs an OAuth app, which in Claude Platform OAuth is a product's registration with Anthropic. An Admin of her company's Claude organization creates it in the Claude Console, and the app gives the product a client ID. If she isn't an Admin, she has to ask a colleague who is.

The request should include branding. On the approval page, customers see the app's name, its logo, and what it asks for, so a gym owner should be able to recognize the product from them.

Claude Platform OAuth is prerelease beta software. It can change and might not be suitable for production use.